Before retiring a gateway in AWS, integration engineer Rosa needs to check whether a particular agent on Amazon Bedrock still connects to it.

She can look with the `anthropic_beta_bedrock_agent` data source, part of the public beta Anthropic Terraform provider, which retrieves a Managed Agents agent on Amazon Bedrock. Its read-only `mcp_servers` attribute lists the MCP servers that the agent connects to. Each entry contains an `aws_agentcore_gateway` object with two Strings. The first, `gateway_arn`, is the ARN (AWS identifier) of the gateway. The second, `name`, is the unique name of the server, and mcp_toolset configurations refer to the server by it.

```hcl
output "gateways" {
  value = [
    for s in data.anthropic_beta_bedrock_agent.ops.mcp_servers :
    s.aws_agentcore_gateway.gateway_arn
  ]
}
```

If her gateway's ARN appears in the output, the agent connects to it, and the entry's `name` tells her what to look for in the mcp_toolset configurations.